An attached spreadsheet is optional when asking Claude on Claude.ai to chart grant options, because no context is strictly required. What the attachment adds is grounding: a sheet with award amounts, rough success rates and deadlines makes the chart reflect the user's actual pipeline. With no sheet, the user describes the funding landscape and Claude can fill the chart from what it knows about the major programs. Success rates supplied that way are less certain for foundations that don't publish them.